# Worked example: a Claude Code session with Bash sandboxing on

Priya starts Claude Code in `~/my-app`. She has turned on Bash sandboxing, which runs Claude's shell commands within limits set by the operating system, and she uses the Manual permission mode, in which Claude Code can ask her to approve commands.

Every shell command passes two stages in order. Permission rules and the permission mode decide whether it runs. The sandbox then restricts it during execution: by default the operating system allows or blocks file writes, and Claude Code checks which websites and servers the command contacts.

**Step 1.** Claude asks to run two commands that create empty files, and Priya approves both.

```bash
touch notes.txt
touch ~/notes.txt
```

The first creates `notes.txt` in `~/my-app`. The second fails, because her home folder is outside the folders that sandboxed commands can write to. On her Mac the error reads `Operation not permitted`; Linux and WSL2 report `Read-only file system`. With sandboxing off, both files would exist. In auto mode, where Claude Code can approve commands without asking, the second write would still be blocked, but Claude could then rerun it outside the sandbox without consulting her.

**Step 2.** Claude installs a package from a registry that Priya hasn't allowed. In the Manual permission mode, Claude Code asks her by default before the command connects. In `bypassPermissions` mode, the command could connect with no prompt.

**Step 3.** Priya finds herself approving many routine commands, so she turns on auto-allow. This sandbox mode approves most sandboxed Bash commands for her, and fewer permission prompts appear.